Hosting costs for a home-renovation planner depend on one question: which of Claude's abilities need code running on the startup's own machines? The founder wants a list before choosing servers.

Anthropic provides two kinds of tools on Claude Platform. Server tools run on Anthropic's infrastructure: web search, web fetch, code execution, advisor, tool search and the MCP connector. Client tools have a schema that Anthropic defines while the application handles execution: memory, bash, text editor, computer use, browser use and wait.

For the planner, looking up building materials with web search needs no execution code from the startup, while the memory tool or text editor tool needs a handler in its application. Both kinds go in the request's `tools` array, alongside user-defined tools such as the planner's own cost estimator. Supported models vary by tool and by tool version.